**Q: How do I push Claude Code settings out through Intune or Jamf?**

A: Use the deployment templates for MDM (mobile device management) in the anthropics/claude-code GitHub repository. They are in the `examples/mdm` folder, which the README of the `examples/settings` folder refers to by the relative path `../mdm`. The templates are for distributing Claude Code settings as enterprise-managed policy, and the README names four routes: Jamf, Iru (Kandji), Intune and Group Policy. The same README recommends testing configuration files locally before deploying them to an organization.